**`status.removal_started` on draining External Storage (Claude API, beta)**

`status.removal_started` is the value to read after the Claude API's Delete External Storage endpoint answers with a 400 on `draining` storage. External Storage is a bucket registered from the organization's own cloud account. On draining storage, that 400 can mean the delete started a removal that can't be undone. Get the storage to check:

```
GET /v1/organizations/external_storage/{external_storage_id}
```

If `status.removal_started` is true, delete the storage again later to finish.